**Polling or Webhook: Waiting for a New Zoom User to Activate**

The Zoom plugin, kept at partner-built/zoom-plugin in Anthropic's knowledge-work-plugins repository, includes a use case called "User and Meeting Creation Chain". Its Step 2 covers the wait between creating a Zoom user and that user becoming active. The step offers two approaches: polling, which it labels "Simple", and a webhook, which it labels "Production recommended".

| | Polling | Webhook |
|---|---|---|
| Function | `waitForUserActivation` | `createUserAndWait` |
| Signal of activation | `user.status === 'active'` | `user.activated` event |
| Time limit | `maxWaitMs`, default 300000 | fixed 300000 ms timeout |

Polling means asking Zoom repeatedly. The signature is `waitForUserActivation(userId, accessToken, maxWaitMs = 300000, pollIntervalMs = 5000)`, so by default it checks every 5 seconds for up to 5 minutes. Each check is a `GET https://api.zoom.us/v2/users/{userId}` request with an `Authorization: Bearer <accessToken>` header, and the response includes `status`. The function returns the user once the status is `active` and throws if time runs out first.

With the webhook, the application waits to be notified. `createUserAndWait` creates the user, then files the promise's `resolve` and `reject` functions, a timeout and the user in a `pendingUsers` Map under the user's ID. An Express route settles the promise:

```javascript
app.post('/webhooks/zoom', (req, res) => {
  const { event, payload } = req.body;
  if (event === 'user.activated') {
    const userId = payload.object.id;
    const pending = pendingUsers.get(userId);
    if (pending) {
      clearTimeout(pending.timeout);
      pendingUsers.delete(userId);
      pending.resolve({ ...pending.user, status: 'active' });
    }
  }
  res.status(200).send();
});
```

The route answers HTTP 200 whatever the event was. If no `user.activated` event arrives within 5 minutes, the timeout deletes the Map entry and rejects the promise with an activation-timeout error.